Nightly PostgreSQL dumps are already scheduled for a car-rental company's damage-report agent, and the engineer is about to close the terminal where she set up its Kubernetes Secrets. She assumes that the dumps alone could bring everything back if the cluster were lost.

They could not. The self-hosted Claude Managed Agents server encrypts the credentials that it stores with the value of `CMA_STORE__CREDENTIALS_ENCRYPTION_KEY`, and a restored database needs that same key. In the cluster, the key sits in the `cma-server-keys` Secret in the `cma-server` namespace.

During the install, the key was generated into a shell variable:

```bash
ENCRYPTION_KEY=$(openssl rand -base64 32)
```

Before closing the terminal, she prints it:

```bash
echo "$ENCRYPTION_KEY"
```

She saves the output somewhere outside the cluster, so that the key is on hand when a dump is restored.